A deny works as well as an allow when Anthropic tests whether your AI security server is back after an Inference hooks circuit breaker trip (Claude Enterprise). Any valid verdict clears the trip and restores enforcement, while any other result leaves the breaker tripped and testing continues. The tests run in the background without using a member's request. They begin 3 minutes after the trip, arrive no more than about once a minute, and stop if an Inference hooks setting is changed. This process is called automatic recovery.